**Minimal Python example of automatic resuming?**

*Just want working code for Resumable Messages with `claude-opus-5-6`, no manual tokens.*

Create the Python client with `BetaAutoResumeMiddleware`, then stream through `client.beta.messages`. Resumable Messages is in beta, and the middleware enables it and sends the beta header for you.

```python
from anthropic import Anthropic, BetaAutoResumeMiddleware

client = Anthropic(middleware=[BetaAutoResumeMiddleware(max_resumes=3)])

with client.beta.messages.stream(
    model="claude-opus-5-6",
    max_tokens=32768,
    messages=[{"role": "user", "content": "Write a 20,000-word guide to SQL indexes."}],
) as stream:
    response = stream.get_final_message()

print(response.stop_details)
```

Here `max_resumes=3` caps the resuming requests for each turn, and `get_final_message()` returns the combined output. Look at `response.stop_details` afterward, because the turn may be unfinished if it reached that cap or got no resumption token.